One circuit breaker serves all three kinds of Inference hooks frame: prompt, tool call and file. A webhook failure on any kind counts toward tripping it, and a trip stops enforcement across the board. Failed file frames can therefore end the checks on prompts and tool calls as well. The exception is the test prompt sent by **Test connection**, which isn't counted. Inference hooks, in which your AI security server returns allow or deny verdicts, are limited to Claude Enterprise organizations.